Promptable and non-promptable are the two classifications an offering can have when a business provides Enterprise Frontier Safeguards (EFS) to its own customers, known as end customers. The classification is applied offering by offering, and it settles two things for each one. The first is the set of end customers that the offering may serve with EFS. The second is the number of user profiles the business needs for that offering.